**Shape of the 200 security posture response**

A successful call to `GET /v1/compliance/organizations/{organization_id}/security_posture` in Claude's Compliance API returns five top-level fields: `comments_status`, `controls`, `evaluated_at`, `organization_id` and `type`, the last always `"security_posture"`. This example holds one control, single sign-on, whose current value is the desired `"On"` and whose rating and status are both `"passed"`:

```json
{
  "comments_status": "not_enabled",
  "controls": [
    {
      "id": "sso_enabled",
      "attestation": {
        "attested_at": "2025-03-12T18:22:41.123456Z",
        "attested_by": {
          "type": "user_actor",
          "user_id": "user_01WxYzAbCdEfGhJkMnPqRsTu"
        },
        "comment": null,
        "state": "in_force"
      },
      "current_value": "On",
      "desired_state": "On",
      "display_name": "Single sign-on (SSO)",
      "rating": "passed",
      "section": "identity_access",
      "setting_name": "sso_enabled",
      "status": "passed"
    }
  ],
  "evaluated_at": "2025-03-12T18:22:41.123456Z",
  "organization_id": "a1b2c3d4-e5f6-4789-a012-3456789abcde",
  "type": "security_posture"
}
```